Viktor works in a small embedded-firmware repository and prefers that Claude Code open and read the files itself instead of passing research to another agent. He still relies on his own custom reviewer agent, so blocking all delegation won't do.

The research and planning handoffs go to two built-in subagents, Explore and Plan. An environment variable removes only those two:

```text
CLAUDE_CODE_DISABLE_EXPLORE_PLAN_AGENTS=1
```

With it set, Claude reads and explores files directly instead of delegating to Explore or Plan. The variable requires Claude Code v2.1.198 or later, so Viktor should check his version first.

This is narrower than adding `Agent` to the `permissions.deny` array, which stops Claude from using the Agent tool to start built-in subagents and custom subagents alike, his reviewer included.